**Q: I've worked on client libraries in several languages. How closely is the Anthropic TypeScript SDK supposed to track the other SDKs, and where is it free to differ?**

CLAUDE.md, the contributor guide in the anthropics/anthropic-sdk-typescript repository, separates behavior from form. On behavior, contributors match the other SDKs: helper and option names, defaults, wire values, retry rules, credential precedence, and environment variables. Structure, naming style, and API shape come from the language at hand, which in this repository is TypeScript. When a change does diverge from the other SDKs, the guide says to put the divergence in the PR description and not in a code comment.